**Our company-wide governance is strong. Can we lean on it and drop the controls inside individual processes?**

Typically not, according to the audit-support skill in Anthropic's finance plugin. Its wording is that entity-level controls "can mitigate but typically cannot replace process-level controls." Entity-level controls are the broad, organization-wide ones, such as the code of conduct, audit committee oversight and the internal audit function. Process-level controls are the ones working within a specific process. Strong governance can lessen risk in a SOX 404 assessment, but in the typical case the controls inside each process still need to exist. The skill does not provide audit or legal advice, and it says qualified financial professionals should review all assessments.